**OnePay in the Claude marketplace**

OnePay is one of the integrations listed in the Claude marketplace, at claude.com/marketplace/plugins/onepay. An integration of this kind links Claude to an outside service, and this one links Claude to a user's own OnePay accounts. The listing states its purpose in a single line, "Get answers about your OnePay accounts from Claude," and presents the connection as a way for people to understand their finances better. The page carries an "Add to Claude" link.

Five account types are named in the listing: Banking, Credit Card, Pay Later, Invest and Crypto. A connected user can view balances across all five. The listing also says that OnePay gives Claude real-time access to the user's data, so that the user can review their financial life in one place.

Balances are the top level of what the integration offers. Below them are individual transactions, which the listing says a user can drill into along three lines: by date, by merchant or by category. The stated aim of that detail is to help the user understand their spending. A question about one month would follow the date, a question about one store would follow the merchant, and a question about a type of purchase would follow the category.

The listing describes one further use, which concerns assets and not spending. A user can monitor their investment portfolio and their crypto holdings alongside their cash, so that all three are part of the same review with Claude.